**Q: I assumed the data cleaning skill in Google Sheets Skills - Automations.app only removes duplicate rows. Is that all it handles?**

Its scope is wider than that. The skill is called google-sheets-data-cleaning, and it ships in the Google Sheets Skills - Automations.app plugin on the Claude marketplace. The listing says it cleans messy Google Sheets exports and names four things that its rules address: types, dates, blanks and duplicate rows. Duplicates are therefore one item out of four. The listing also describes the rules as reproducible, so the skill's method is cleanup by rules that can be applied again.